**If someone shares their screen with sound in a Zoom Video SDK session, that's just handed to me as that participant's audio, isn't it?**

It isn't. On Windows, the Zoom Video SDK has a dedicated delegate callback for shared content, `onSharedAudioRawDataReceived(AudioRawData* data)`. According to the Zoom plugin's raw audio capture guide in Anthropic's knowledge-work-plugins repository, it carries audio from the screen share, separate from participant audio.

```cpp
void onSharedAudioRawDataReceived(AudioRawData* data) override {
    // Audio from shared content
    // Separate from participant audio
}
```

Override it in your `IZoomVideoSDKDelegate` class when you need the sound of shared content. It takes only the `AudioRawData*` argument, with no user parameter.